**Q: How does the Zoom plugin's Next.js example actually sign the Video SDK token? Which library, which algorithm?**

It uses the `jsrsasign` library with HS256. In the `ui-toolkit/web` skill of the partner-built Zoom plugin (anthropics/knowledge-work-plugins), the API route takes its credentials from the environment variables `ZOOM_VIDEO_SDK_KEY` and `ZOOM_VIDEO_SDK_SECRET`. It then calls `KJUR.jws.JWS.sign` with the algorithm, the stringified header, the stringified payload and the secret:

```typescript
import { KJUR } from 'jsrsasign';

const oHeader = { alg: 'HS256', typ: 'JWT' };

const signature = KJUR.jws.JWS.sign(
  'HS256',
  JSON.stringify(oHeader),
  JSON.stringify(oPayload),
  ZOOM_VIDEO_SDK_SECRET
);

return NextResponse.json({ signature });
```

Here `oPayload` is the object holding the token's fields, such as `app_key`, `role_type` and `tpc`, with `app_key` set to `ZOOM_VIDEO_SDK_KEY`. The signed JWT goes back to the caller as `{ signature }`.